Sessions on the Claude API are dynamic resources, unlike the relatively static agents and environments that are configured with the `ant` CLI. An application drives sessions through an Anthropic SDK. It creates one for each task, streams the session's events, reacts to tool calls, and integrates the result into the product. The typical SDK calls for this work are `sessions.create()`, `events.stream()` and `events.send()`.